`FromEnv()` appears on two credential helpers in the platform packages of the Anthropic C# SDK. `AnthropicBedrockCredentialsHelper.FromEnv()` is accepted by `AnthropicBedrockClient`, the Amazon Bedrock `bedrock-runtime` client in `Anthropic.Bedrock`. `DefaultAnthropicFoundryCredentials.FromEnv()` goes with `AnthropicFoundryClient`, the Microsoft Foundry client in `Anthropic.Foundry`. Neither helper is mandatory, because both clients also work with explicit credentials.